**`scheduled_time` listeners in the email-agent demo**

`scheduled_time` is one of the event types for listeners in the email-agent demo of the `anthropics/claude-agent-sdk-demos` repository. A listener is a TypeScript file that exports a `config` object and an async `handler`. With `event: "scheduled_time"`, the listener is triggered at specified times, based on cron. Its handler does not get an `Email` object. The first argument is `{ timestamp: Date, cron?: string }`, and the second is the `ListenerContext`, which supplies methods such as `notify`.

```typescript
export const config: ListenerConfig = {
  id: "daily_summary",
  name: "Daily Morning Summary",
  enabled: true,
  event: "scheduled_time"
};
```